**Runbook: conditions and actions while raising effort on a Claude model**

Use these rules during an eval-driven cost search over Claude models and effort levels. A *row* is one model across its effort levels, *stepping right* means trying higher effort on that model, and the *incumbent* is the configuration currently holding the lead.

**If no noise bar has been measured,** do not start. Repeat the incumbent configuration, or derive pass@k from existing results files. The margin above the quality floor and the promotion rule both need this figure.

**If a probe has been run only once,** record realized thinking tokens, output tokens and tool rounds per case. These are the signals a single run reports honestly, unlike small score differences.

**If you have just stepped right,** compare realized thinking tokens with the previous cell before crediting the step.

- When they changed, the effort dial is alive for this model family and the step can be evaluated.
- When they did not change, the dial is dead for this family. Mark the row exhausted, since additional steps purchase the same cell for more money.

**If the score fell after a step right,** remember that effort curves differ by model family and are not always monotonic. Measured cases include a family in which medium beat high. A small drop on one run may also be sampling noise.

**If someone proposes testing only the ends of a row,** point out that a knee in the score curve is invisible to endpoint sampling.

**If a session's cost is being measured,** hold effort constant from the first turn to the last. On the Messages API the top-level effort shapes the rendered prompt, so a switch can invalidate the cache, and the extra cost lands in the effort arm's numbers.